**Why does Claude Code warn about my temp folder?**

*Q: I'm fairly new to environment variables. I pointed `CLAUDE_CODE_TMPDIR` at `~/tmp`, and now Claude Code shows a warning about it. The tilde means my home folder, doesn't it?*

A: Only once it has been expanded. If the value reaches Claude Code as the literal text `~/tmp`, it isn't a full path. Claude Code 2.1.359 (January 5, 2027) added a warning for when `CLAUDE_CODE_TMPDIR` or the system temp folder isn't a full path, and an unexpanded `~/tmp` is the typical example. Write the complete path to the folder in place of the tilde form. The same check covers the system temp folder, so look at that too if the warning appears and you never set `CLAUDE_CODE_TMPDIR`.